The Admin API for project tags was announced by Anthropic in the claude.com changelog on Dec 10, 2026. The entry stated that the feature was available in beta for eligible Claude Enterprise organizations. Project tags are labels placed on claude.ai projects so that usage and cost reports can be grouped by them, and the announcement made those tags manageable through the Admin API.